**Q: I left out the secret when subscribing to an MCP webhook, expecting the server to generate a signing key and send it back. Why doesn't that work?**

The secret comes from your side. In the Model Context Protocol (MCP) Events extension (SEP-3415, created 2026-10-05, status Final), `delivery.secret` in `events/subscribe` is REQUIRED. The client supplies the HMAC signing secret, and the server never generates one.

The format is fixed too. The value MUST be a Standard Webhooks symmetric secret, which is the literal prefix `whsec_` followed by the base64 encoding of 24 to 64 random bytes:

```json
"secret": "whsec_<base64-of-24-to-64-random-bytes>"
```

Servers MUST reject any other value with `InvalidParams`, so a plain passphrase or a secret with only 16 bytes behind it is refused.